**Strange one: a `memory_store.created` webhook reached my endpoint, and nobody on my team created a store. Is something wrong?**

Probably not. In Claude Managed Agents (beta), `memory_store.created` fires when you create a memory store and also when an Anthropic-operated process clones one of your existing stores.

It is one of three memory store webhook events. The other two are:

- `memory_store.archived`: the store was archived. Archiving a store that is already archived emits nothing.
- `memory_store.deleted`: the store was deleted, including the case where it had been archived beforehand.

These events cover the store as a whole. Individual memories and memory versions emit no webhook events, so adding or changing a single memory won't notify your endpoint.